**Statuses `⏸ Pending approval` and `⊘ Disabled for this project`**

Two `claude mcp list` indicators in Claude Code relate to how a project treats a Model Context Protocol (MCP) server:

* ``⏸ Pending approval (run `claude` here and approve when asked)`` marks a project-scoped server, the kind shared with everyone who clones the project, that you haven't approved yet.
* `⊘ Disabled for this project (re-enable via /mcp)` marks a server that the project's `disabledMcpServers` list has turned off for this project.

Each message includes its remedy: start `claude` in that directory and approve, or use the `/mcp` command inside a session.